# How to start a Claude Code session on a remote machine from Claude Desktop

These steps add an SSH connection in Claude Desktop and start Claude Code on the remote machine. If your organization runs Desktop on a third-party provider such as Amazon Bedrock, use the third-party SSH guide instead.

1. In the **Code** tab, open the environment selector, the control whose tooltip reads **Runs on** or **Environment**. When it's hidden, open the folder menu (the first control under the prompt box) and then **Environments**.
2. Select **Add SSH connection**. It may be inside the **Other machines** submenu.
3. Fill in **SSH host** with one of three forms: a name from `~/.ssh/config` like `devbox`, an address like `dev@build.example.com`, or an `ssh` command limited to a port, a user, or a key file. Other options, `-J` for example, belong in a `Host` entry in `~/.ssh/config`.

```
ssh -p 2222 -i ~/.ssh/id_ed25519 dev@build.example.com
```

4. Select **Test connection** and answer any dialogs. At `Connect to SSH host?`, select **Connect** only for a host you trust. At `Connect to <host> for the first time?`, check the host key, which proves the machine's identity, before **Trust and connect**. A login prompt may ask for a password, key passphrase, or one-time code.
5. Save with the **Add SSH connection** button.
6. In **Select remote folder**, open the folder that holds your code and select **Select folder**. If no dialog appears, use **Choose folder** beside the environment selector.
7. If `Trust this workspace?` appears, select **Trust workspace** only when you trust the folder's contents.
8. Type the task in the prompt box and press **Enter**.